**`syncClaudeAiSkills`**

`syncClaudeAiSkills` is a Claude Code managed setting that controls whether skills sync to Claude Code. Skills that an owner provisions for a Claude Team or Enterprise organization load in Claude Code as well, for users who sign in with their Claude account. Setting `syncClaudeAiSkills` to `false` in Claude Code managed settings stops that syncing.